**The life cycle of a federated access token**

Under Workload Identity Federation, a workload hands Anthropic a JSON Web Token (JWT) signed by its identity provider and gets back a short-lived access token for the Claude API. The Anthropic SDK caches that access token and replaces it before it expires.

*Birth.* Two limits apply at minting, and the smaller one sets the lifetime. One is `token_lifetime_seconds` on the federation rule, the set of match conditions that the JWT must satisfy; its default is 3,600 seconds. The other is double the time that the presented JWT has left. This second limit keeps the Anthropic token from surviving much longer than the upstream identity behind it. A floor of 60 seconds applies to the result. A JWT with 25 minutes left, under a default rule, therefore yields 3,000 seconds, and a JWT with 10 seconds left yields 60.

*First attempt at renewal.* With 120 seconds to go, the SDK tries a new exchange, called the advisory refresh. An unreachable token endpoint is tolerated here: the SDK goes on using the cached token, which remains valid for roughly 90 more seconds.

*Last attempt.* With 30 seconds to go comes the mandatory refresh. If this exchange fails, the result is an error, since a token so near expiry is not safe to keep serving.

For the 3,000-second token above, the two refresh points fall at 2,880 and 2,970 seconds after minting.

*Input to each renewal.* Every exchange begins with a fresh read of the file named by `ANTHROPIC_IDENTITY_TOKEN_FILE`. Rotated projected tokens are picked up automatically this way. Kubernetes service-account tokens are one example, as they rotate well before their `exp` claim.